Missing dependencies once caused Claude Code to turn its sandbox off without telling the user, even though the user had asked for sandboxing. Anthropic marked the fix as a security item in version 2.1.78: a visible warning now appears at startup when the dependencies are absent. The condition that triggers it is missing dependencies combined with the setting `sandbox.enabled: true`.